**Users never see the thinking part of a response, so it seems harmless to leave it out when I send the history back. We're on Claude Opus 5.5. Am I missing something?**

You are. Claude Opus 5.5 has preserved thinking, and on such models the Claude API should receive each assistant turn exactly as it came, thinking blocks included. Dropping those blocks has two possible costs: the request can fail, or it can cost more output tokens. There is one case with separate rules. After a compaction replaces older history with a summary, the turns you keep after that summary have their own rules for when their thinking goes back and when it is removed. Check the rules on compaction and preserved thinking for those turns, since such a request can still fail.